A small game studio wants an agent to playtest a desktop build. The level editor loads slowly, and running a character forward means keeping a key pressed for several seconds, which single taps can't imitate.

Two timed member tools in Claude's computer use toolset, `computer_toolset_20260801`, fit. `wait` takes `duration` in seconds and pauses before the next action, for example while an application loads. `hold_key` takes a key or combination in `text` plus `duration` in seconds, and keeps it down for that long. Both durations go up to 300 seconds.

An `input` for `wait`:

```json
{ "duration": 20 }
```

An `input` for `hold_key`:

```json
{ "text": "shift", "duration": 5 }
```

The studio's application performs the pause or the key hold when the call arrives, since it runs every call itself.